Teams that handle support in Zendesk, Freshdesk or HubSpot Service Hub will find those products named as other options by Anthropic's Customer Support plugin, which lives in the knowledge-work-plugins GitHub repository. For a team on Intercom, the server is one that the plugin already includes. All four products fall under one connector category, the support platform, which plugin files refer to with the placeholder `~~support platform` instead of naming a product.